Halfway through September, an employee moved from sales to support, and the IT administrator wonders which department should carry her Claude spend. On the Claude API's Get Cost By Dimension endpoint, `rbac_group_ids[]` filters to usage attributed to RBAC (role-based access control) groups. A row matches when the user belonged to any listed group on the UTC day the usage occurred, so her spend follows her membership day by day. Usage with no group attribution never matches. The filter accepts tagged IDs (`rbac_group_...`) or bare group UUIDs, and it cannot be combined with grouping by a tag.

```http
GET /v1/organizations/analytics/cost?starting_at=2026-09-01T00:00:00Z&rbac_group_ids[]=rbac_group_...
anthropic-beta: analytics-usage-cost-2026-08-24
```

This beta endpoint needs an API key with the `read:analytics` scope or an Admin API key, and it returns a 400 error to organizations with HIPAA readiness enabled.